**`scope` on `claude_code_security_webhook_created`**

`scope` is an optional field of the `claude_code_security_webhook_created` activity in the Claude Compliance API feed (`GET /v1/compliance/activities`). It says which scan projects in its workspace a Claude Code Security outbound webhook covers. `"single_project"` means the one project named in `scan_project_id`, whether shared or private. `"organization_shared_projects"` means any project while it is shared with the organization. `"all"` means any project, shared or private. A fourth possible value is `"unspecified"`. Records written before the field was introduced do not include it.